Three questions help review a hand-written conversation loop for the Claude API. Does it replay every assistant turn unmodified, all blocks present and in their original order? Do `system` and `tools` stay identical from start to finish? Does it add to `messages` without changing, reordering, or deleting earlier entries? A no to any of them means the code should be tested before it moves to Claude Fable 5.2 or Claude Mythos 5.2. These models return a 400 error for a failed prefix check, the test for edits ahead of a thinking block.